Rejected sign-ins shortly after changing how an app's ID tokens are signed can come from the transition period in Sign in with Claude, a beta feature. For up to 2 minutes, tokens may arrive as ES256 or as RS256, and a library that accepts just one may refuse some. Where possible, accept both algorithms after changing **ID token signing algorithm** in the Claude Console.